An AI governance counsel is about to sign off on a review of a proposed AI tool. It mentions that the EU AI Act is Regulation (EU) 2024/1689. She has known that for some time and asks herself whether she may skip checking it.

In the use-case-triage skill of Anthropic's claude-for-legal ai-governance-legal plugin, such a citation carries the `[settled]` tag when it comes from model knowledge. The tag marks stable, well-known statutory and regulatory references that are unlikely to have changed. The skill's own examples are GDPR Art. 22 as a concept and the existence of Regulation (EU) 2024/1689 as the EU AI Act.

The tag does not excuse her from checking. The skill says `[settled]` references should still be verified before certifying, but at lower priority than citations tagged `[verify]` or `[verify-pinpoint]`.